**Q: My manager wants a reason to move off Claude Haiku 4.5. On paper, what does the newer Haiku give us?**

Claude Haiku 5.5 is the current Haiku model, and Claude Haiku 4.5 is legacy. Side by side:

| | Claude Haiku 4.5 | Claude Haiku 5.5 |
| :---- | :---- | :---- |
| Context window | 200K tokens | 1M tokens |
| Max output (synchronous Messages API) | 64K tokens | 128K tokens |
| Input / output per million tokens | $1 / $5 | From $0.10 / $0.50 |
| Thinking | Extended | Adaptive |
| Default effort (Claude API) | Not supported | `medium` |
| Reliable knowledge cutoff | February 2025 | June 2026 |

The Haiku 5.5 price is a starting figure, hence "from". Thinking also works differently: extended thinking is the manual `budget_tokens` mode, whereas adaptive thinking lets the model decide how much to think, steered by effort.